The question you have about a Claude Managed Agents (beta) session points to the tool to use. To learn what the agent did without writing code, open the Claude Console's session viewer. To learn how much the work consumed, read the session's totals in `usage` (C# and Go SDK users read `Usage`). To get turns, model requests and tool uses into an observability platform that you already run, set up OpenTelemetry tracing.